# Worked Example: Diagnosing Claude Code on a Remote Machine

Priya connected to a build server over ssh, opened tmux and started Claude Code 2.1.219 (July 24, 2026). Four things needed explaining.

A warning said that transcript writes were failing. Claude Code 2.1.217 (July 21, 2026) had added this notice for causes such as a full disk, together with a second warning for session saving switched off by an inherited environment variable. Both replaced silent transcript loss. Priya checked the disk, found it full and freed space.

Next, one of her MCP (Model Context Protocol) servers would not connect. She ran:

```bash
claude mcp list
```

Version 2.1.219 had made this command, and `/mcp` inside a session, show the HTTP status and error text for a failed connection. It also warned about MCP config values with hidden leading or trailing whitespace, and a trailing space turned out to be in one of hers. Had config validation skipped a `--mcp-config` entry, her terminal run would have printed a startup warning, and a headless run would have listed the entry under `mcp_server_errors` in the stream-json init event.

Her administrator's managed MCP allowlist held a `${VAR}` entry whose variable she had defined in a settings file's env. Since 2.1.219, such allowlist and denylist entries resolved from the startup environment and the managed-settings env instead, so she exported the variable before launching.

Finally, the footer PR badge was clickable despite ssh and tmux. Version 2.1.217 had made those links work even when terminal support could not be detected, and `FORCE_HYPERLINK=0` was the way to opt out.